**Which product to consider first for a chat product**

Building a chat product that customers will use? It will need somewhere to run, conversation sessions and a user interface. With the Claude Agent SDK, hosting is your job, but another Anthropic product supplies all three already. The recommendation in the Claude Cookbook's May 22, 2026 hosting guide is therefore to evaluate Claude Managed Agents before committing to the Agent SDK.